**Automated security reviews in Claude Code**

Automated security reviews are a capability of Claude Code, the Anthropic product for using Claude in the terminal to write, review, and ship code. As the name indicates, they are reviews focused on security that are carried out in an automated way. The Claude Help Center devotes one article to these security reviews and a different article to setting up Code Review for Claude Code.